**Q: Am I right that the v2 API can show me who has been granted what on a Confluence space?**

Yes. In the Confluence Cloud v2 API, this call returns a space's permission grants:

```
GET /api/v2/spaces/{id}/permissions
```

The confluence-api skill's reference in Anthropic's claude-tag-plugins repository gives the shape of each result as:

```
{principal:{type,id},operation:{key,targetType}}
```

The `principal` object, with its `type` and `id`, identifies who holds the grant. The `operation` object, with its `key` and `targetType`, describes what was granted. Because this is a v2 path, `{id}` is the space's numeric ID and not a key like `ENG`. Granting a permission is listed separately, as a v1 call.